After some Zoom events, a tutoring company's billing sheet shows the same session logged twice. The contractor who wrote the integration suspects his own code, since it adds a row every time Zoom sends his server a notification.

Those notifications are webhooks, and repeats are to be expected. The REST API troubleshooting guide (`common-issues.md`) in the Zoom plugin from Anthropic's knowledge-work-plugins repository states: "Webhooks are at-least-once delivery: design idempotent handlers."

At-least-once delivery means that a given event may arrive more than one time. An idempotent handler is one whose effect is the same whether it processes an event once or several times. The contractor's handler is not idempotent, because each delivery creates a row. He should redesign it so that a second delivery of the same Zoom event leaves the billing sheet unchanged.